**How to manage a service account and its workspaces with the Anthropic TypeScript SDK (beta)**

Service accounts live at `client.beta.organization.serviceAccounts`, and their workspace memberships live one level down at `serviceAccounts.workspaces`. In the code, `client` is an SDK client and each variable ending in `Params` is the parameters object for that call.

```ts
const accounts = client.beta.organization.serviceAccounts;

await accounts.create(createParams);
await accounts.workspaces.add(serviceAccountID, addParams);
await accounts.workspaces.list(serviceAccountID, listParams);
await accounts.workspaces.remove(workspaceID, removeParams);
await accounts.archive(serviceAccountID, archiveParams);
```

1. **Create the account.** `create` POSTs to `/v1/organizations/service_accounts` and returns a `BetaServiceAccount`. To see existing accounts first, call `list({ ...params })`, a GET on that path that yields a `BetaServiceAccountsPageCursor`.
2. **Add a workspace membership.** `workspaces.add` takes the service account ID, POSTs to `/v1/organizations/service_accounts/{service_account_id}/workspaces`, and returns a `BetaServiceAccountWorkspaceMember`.
3. **Check the memberships.** `workspaces.list` also takes the service account ID. It sends a GET to the same path and returns a `BetaServiceAccountWorkspaceMembersPageCursor`.
4. **Read or change the account.** `retrieve(serviceAccountID, { ...params })` is a GET and `update(serviceAccountID, { ...params })` is a POST, both on `/v1/organizations/service_accounts/{service_account_id}`. Each returns a `BetaServiceAccount`.
5. **Remove a membership.** Here the first argument changes to the workspace ID rather than the service account ID. The request is `DELETE /v1/organizations/service_accounts/{service_account_id}/workspaces/{workspace_id}`, and the result is a `WorkspaceRemoveResponse`.
6. **Archive the account.** `archive` POSTs to `/v1/organizations/service_accounts/{service_account_id}/archive` and returns a `BetaServiceAccount`.